When the evidence does not settle whether a developer meant a code path to run before its boundary, guessing would mislabel it, since many such paths are deliberate and necessary. The instruction for Claude in a genuinely ambiguous case is to mark the item unknown and put the question to the user. In all cases, intent rests on recorded evidence and not on assumption. This rule belongs to step 6 of the early reachability audit, stage 2 of the attack-surface-analysis skill in the Claude Security plugin for Claude Code.